# Design note: moving a data-analysis service off Claude Opus 3, July 2025

**Context.** The service sends data questions to Claude Opus 3 through the Messages API. Anthropic announced that model's deprecation on June 30, 2025. The candidates for replacement are Claude Opus 4 and Claude Sonnet 4, launched on May 22, 2025 with extended thinking, in which the model reasons step by step.

**Displaying reasoning.** The interface will label the reasoning panel "summary." With Claude 4 models, extended thinking returns a summary of the thinking process by default. The complete thinking comes back encrypted in the `signature` field of the `thinking` block, so that field is not text for display.

**Sampling.** The service leaves `top_p`, the nucleus sampling parameter, unset. Its default has been 0.99 for all models since May 22, 2025, down from 0.999, a change made to raise answer quality and reduce tool errors. We accept the new default. If a comparison with old baselines needs the earlier setting, sending 0.999 reverts it. With extended thinking enabled, values between 0.95 and 1 can be set, a range that contains both numbers.

**Data files and computation.** Two features launched in beta on May 22, 2025 fit this work. The Files API uploads files that can then be referenced in the Messages API and in the code execution tool. That tool, in its first version, runs Python code in a secure, sandboxed environment. Datasets will be uploaded through the first and analyzed with the second.

**Addendum, September 2025.** Version 2 of the code execution tool launched in beta on September 2, 2025. It replaces the Python-only design with Bash command execution and direct file manipulation, so the analysis step should be reviewed against it.